The `before_script` of the Amazon Bedrock job example for Claude Code GitLab CI/CD (beta) begins by installing tools and Claude Code:

```yaml
  before_script:
    - apk add --no-cache bash curl jq git aws-cli
    - curl -fsSL https://claude.ai/install.sh | bash
    - export PATH="$HOME/.local/bin:$PATH"
```

The third line is needed because the installer places `claude` in `~/.local/bin`, a directory that isn't on PATH in the job's `node:24-alpine3.21` image.